When extended thinking is in use, a Claude Agent SDK agent's output includes `thinking` blocks. Whether the text inside those blocks is delivered to the calling application is configurable. A developer who wants to receive that text, or who does not want to, should look at `ThinkingConfig` and set its `display` field. The field has that same name for Python developers and for TypeScript developers.